**Q: To save time, I drop the top-level effort setting once a conversation gets past the hard part. Can I keep doing that after adopting message threads on the Claude API?**

Expect a conflict. A message thread lets later calls send only their new messages, and it holds part of the request fixed. Techniques that change a setting partway through a conversation clash with it, and a top-level change of effort is one of them.

Others in the same group are a top-level change of thinking, a model router that switches models between turns, and any edit to `system` or `tools`. List every setting your code alters mid-conversation, then compare that list with the thread's field rules and its unsupported features before turning the thread on.